**Steps to attach a customer-managed key**

*Q: First time doing this. Where in the Claude Console do I hook up our encryption key?*

Start outside the Console: create the customer-managed key (CMEK) in AWS KMS, Google Cloud KMS, or Azure Key Vault, and register it with Anthropic. Then, as an Organization Admin whose organization has access to customer-managed keys, do the following for each Claude Platform workspace that will use it:

1. Open the Data retention page at https://platform.claude.com/data-controls/retention and select the workspace at the top.
2. Choose your key under **Encryption key** and save.

Check your selection before saving, since the attachment is permanent. For a workspace that will use customer-owned storage, connect a storage destination to the organization first.